During code review at an astronomy-education site, a colleague points to a branch that raises an exception whenever a flagged message arrives with a sender type outside a fixed list. The author argues that the list covers every type seen so far.

The colleague is right to object. The code parses message reads from the Safety Cases API, which is in beta within the Compliance API and returns the flagged messages listed in a Safety Case from Anthropic. Three parts of a read are open-ended: `actor` (the recorded sender), `read_reason`, and `content_unavailable_reason`. Anthropic can add new types for each of them.

A read can carry this value:

```json
"read_reason": { "type": "safeguards_review" }
```

The parser should accept types that it doesn't know in all three places. The author replaces the exception with a default branch that keeps the record.